**How to set up CMEK on Claude Platform with an AWS KMS key (Python)**

These steps use the Admin API and the Python SDK to connect an existing AWS KMS key to a Claude Platform workspace as a customer-managed encryption key (CMEK). Claude Platform on AWS is a different product with its own CMEK setup steps.

**1. Authenticate.** Put an access token that has the `org:admin` scope in `ANTHROPIC_AUTH_TOKEN`, then unset `ANTHROPIC_API_KEY`. If both remain set, the SDK sends the API key.

**2. Create the external key.** An external key is the record that points to your KMS key. Supply the key's ARN as `kms_arn`.

```python
import anthropic

client = anthropic.Anthropic()

external_key = client.organization.external_keys.create(
    display_name="<friendly-name>",
    geo="us",
    provider_config={"type": "aws", "kms_arn": "<key-arn>"},
)
print(f"id: {external_key.id}")
```

The printed `id` begins with `ekey_`. Copy it, because the remaining two calls both take it.

**3. Validate it.**

```python
validation = client.organization.external_keys.validate("ekey_<id>")
print(f"status: {validation.status}")
print(f"error: {validation.error}")
```

A working key gives `status` equal to `success` and a null `error`. A `status` of `failure` comes with the reason in `error`.

**4. Attach it to a workspace.** Attachment is permanent, so check the workspace ID, which starts with `wrkspc_`, before you run this call.

```python
workspace = client.organization.workspaces.update(
    "<workspace-id>", external_key_id="ekey_<id>"
)
print(f"external_key_id: {workspace.external_key_id}")
```

The updated workspace reports the attached key's ID in `external_key_id`.